The Attio integration for Claude offers what its Claude marketplace listing calls "meeting intelligence". The listing uses that phrase to cover three activities: searching call recordings, accessing transcripts, and surfacing key insights. These features sit alongside the integration's broader role of letting users search, manage and update their Attio CRM (customer relationship management system) from Claude.